**I switched off "Always allow for connector tools," so Claude now has to ask before every single connector action everywhere. Correct?**

Not everywhere. In the new unified Claude experience on Enterprise plans, turning off Always allow for connector tools in Organization settings means members can't give a connector tool a standing approval, so Claude asks each time. Two cases fall outside it, though: scheduled tasks, and tasks on a member's computer running in Automatically approve mode, where Claude approves actions on its own. If you want to limit a particular tool in scheduled tasks in the cloud, set that tool's connector policy to Needs approval or Blocked.